Google Cloud credentials, a hand-written worker and no memory stores: these three conditions describe running your own sandbox on the Google Cloud platform operated by Anthropic. An environment key plays no part in authentication. The worker calls the Environments Work endpoints itself, because Claude Models on Google Cloud (Anthropic managed) supports neither the SDK worker helpers nor the `ant beta:worker` command. The feature with these limits is self-hosted sandboxes, a beta on that platform.